An online bookstore generates short blurbs with Claude and saves every reply to an archive. The developer wrote a function that copies each attribute of the reply into a new dictionary by hand, and a second one that turns the dictionary into text for storage.

Neither function is needed with the Anthropic Python SDK. Its responses are Pydantic models that come with conversion helpers. Calling `to_json()` on the message produces a JSON string, and calling `to_dict()` produces a Python dictionary.

```python
from anthropic import Anthropic

client = Anthropic()

message = client.messages.create(
    max_tokens=1024,
    messages=[{"role": "user", "content": "Write a blurb for a mystery novel"}],
    model="claude-opus-5-6",
)

json_str = message.to_json()
data = message.to_dict()
```

The bookstore can write `json_str` to its archive and pass `data` to any code that expects a dictionary.